A desktop coding assistant has a dropdown where people choose how hard Claude should work on a request. Tomás, its developer, wants the choice saved exactly as it would be if the person had typed the matching slash command in Claude Code, without writing his own storage for it.

The TypeScript Claude Agent SDK covers this through `updateSettings()`. Version 0.3.277 added `'userSettings'` as a source for that method. With this source, `updateSettings()` accepts a single setting, `effortLevel`, and saves it for the session's current model in the same way the `/effort` command saves it.

Two limits shape his design. Other preferences cannot go through the `'userSettings'` source, because it accepts only `effortLevel`. The saved level is also tied to the model that the session is currently using.